An after-school tutor wants to help a student who freezes at a blank page, so he writes the first half of a sentence for her. He then wonders how much of the sentence is too much. The English language arts (ELA) reference of Anthropic's `k12-lesson-differentiation` skill separates two kinds of opening. A starter such as "The author argues that slavery was wrong because…" is listed as a failure because it answers the task. A sentence support such as "The author argues that ______ because ______" is acceptable because it structures the student's own thinking without completing it. Another accepted example is "My claim is ______. One reason is ______." In the accepted versions, the blanks hold the content that the student has to work out.